One task short: that is how a workout-plan generator's low-effort run finished against its required eval score. Repeat runs of the old setup had varied by more than that. The developer's script is about to raise effort automatically.

The script needs one more branch. In an eval-driven cost search over Claude API model tiers and effort levels, a fail normally moves the walk one step right, to higher effort on the same tier. But a fail that lands inside the noise bar of the quality floor is re-tested before the walk steps right on its account. The noise bar comes from the baseline repeats, and the floor is the score registered before round 1.

Compare the shortfall with the noise bar. Inside it, rerun the same cell. Outside it, take the step to higher effort.